**The tool decision event in Claude Code's OpenTelemetry export**

When Claude Code makes a permission decision about a tool call, it logs an event named `claude_code.tool_decision`. The attribute `tool_name` says which tool was involved, for example "Read", "Edit", "Write" or "NotebookEdit", and `decision` holds either `"accept"` or `"reject"`. Coverage has one gap. When a `Read` or `Edit` deny rule refuses a Read, Write or Edit call, the refusal takes effect, but most of these calls send no event.

Every event states where the tool came from in `tool_source`, which is always present and has three possible values. The CLI's own tools report `"builtin"`. MCP servers in general report `"mcp"`. The value `"sdk_host_builtin_mcp"` marks a server that Claude Desktop provides in-process, including connectors and servers that a user added in the app, when the session is one that Claude Desktop owns.

Two identifiers connect a decision to other records, and they point in different directions. The first, `tool_use_id`, is unique to the tool invocation and is the same value that hooks receive, so data captured by a hook can be lined up with the telemetry event. The second, `request_id`, points to the API side. It identifies the API response that contained the tool call, or the Code Mode code that made the call, which lets you join the decision to that response's API events. It requires Claude Code v2.1.310 or later, and it is absent in two cases: the response had no request ID, or no API response contained the call or its code.